A game developer has helper agents working inside his current Claude Code session, an agent team, and a second session running in the background. He wants to know which of these Claude can message, and one terminal he expected is missing from the list.

Running `/list-agents` in Claude Code shows what Claude can reach for cross-session messaging, which passes text between sessions (v2.1.224 or later on macOS and Linux, including WSL 2; v2.1.234 or later on native Windows). The rows include subagents, the agents running inside the current session; teammates from this session's own agent team; and his other Claude Code sessions on the same machine, background sessions among them. A local session is listed only when it binds an inbox socket, so a session that hasn't bound one won't appear.